**`client.beta.sessions.update` with a Linear MCP server (Python SDK)**

`client.beta.sessions.update(session.id, agent={...})` rewrites the agent configuration of a Claude Managed Agents session (beta). The session must be `idle` with no open workflow run, and each array passed in fully replaces the previous one. Below, Linear shows up twice: as a server definition and as a toolset that names it.

```python
client.beta.sessions.update(
    session.id,
    agent={
        "tools": [
            {"type": "agent_toolset_20260401"},
            {"type": "mcp_toolset", "mcp_server_name": "linear"},
        ],
        "mcp_servers": [
            {"type": "url", "name": "linear", "url": "https://mcp.linear.app/sse"}
        ],
    },
)
```

After this call, the session has exactly these two tool entries and this one server.